Being accepted by the API and being covered under HIPAA readiness are separate things. One tool on Claude Platform shows the difference: including it in a request triggers no block, yet it is not HIPAA eligible and HIPAA readiness doesn't cover it. That tool is the browser use tool, the client toolset Claude uses to navigate and act on webpages. The lack of an error on such a request says nothing about HIPAA coverage.